Marta runs revenue operations at a twelve-person software company. Her reps already use Apollo.io, and several of them spend much of the day in Claude Code or Cowork. She wants to know whether the two can be connected without her building anything herself.

The Apollo plugin, listed in the Claude plugin marketplace, is meant for this case. Its listing describes it as a one-click MCP server integration with Apollo.io, and it names two Claude products that it serves: Claude Code and Cowork. The marketplace page has an "Add to Claude" link.

The listing gives four kinds of work the plugin covers: prospecting, enriching leads, loading outreach sequences and querying sales analytics. For Marta's team, that spans finding new leads, filling in their details, placing them in outreach and asking about the sales figures in Apollo.io.